To see how the investment entities in a Juniper Square workspace connect, a user can have Claude draw them as boxes and lines with ownership marked on each link, published as a Claude artifact. A roll-up table listing every position that a fund owns is the other option. Both come from the entity-org-chart skill in the Juniper Square plugin for Claude.